**I thought using our own encryption key was exclusive to Enterprise Frontier Safeguards. True?**

No, both setups allow it. With Enterprise Frontier Safeguards (EFS, in beta), Sealed Safety Data, meaning the prompts, responses, and model reasoning written to your bucket, is encrypted with your own key, which is the recommended choice, or with an Anthropic-managed key.

On the default Anthropic managed option, Enterprise Data Controls covers two things: the key and review. Data there is encrypted with an Anthropic-managed key or with your key. Safety Cases, the flagged cases from automated safety monitoring, are reviewed either by a small, specialized team at Anthropic or by your team. Under EFS, by contrast, the reviewer is always your team.